**After the upgrade we added a beta flag to our apps. If the self-hosted Claude Managed Agents servers return to an older version, will they just ignore it?**

Don't count on that if the flag is `self-hosted-2026-12-01` and the older version is 0.17.0 or earlier. Those releases can refuse that beta, so clients that still send it can be turned away once the old servers are up. Make the client change part of the rollback: while your clients are stopped, remove `self-hosted-2026-12-01` from them. Also read `CHANGELOG.md` in the new release's archive, which lists any extra work needed to go back from each release.